**Q: A colleague told me people in the audience can hop onto the Agent Battle bot's Minecraft server without a Microsoft account. Is that true?**

That's true, and it depends on one setting. The Agent Battle bot server in anthropics/cwc-workshops relies on this line in `server/server.properties`:

```
online-mode=false
```

The setting removes the Mojang authentication requirement, so audience members can join with any username and need no Microsoft account. The bot's README describes the line as "load-bearing". It fits the purpose of the bot server, which is open-source so that the audience can join the same server as the bot during demos. The `server.sh` script launches the Minecraft server in this offline mode.